Two messages in the developer portal for Anthropic's directory report that push access to a plugin's GitHub repository couldn't be confirmed, and each has its own fix.

* **GitHub isn’t connected for this Claude organization**: select **Connect GitHub** in the message to connect your account, then try again.
* **The connected GitHub account can’t push to this repository**: ask an admin of the repository to give your GitHub account write access, then try again.